The `anthropics/claude-agent-sdk-demos` repository keeps each Claude Agent SDK demo in its own directory with dedicated setup instructions. To run one, clone the repository, enter it, and change into the demo's folder:

```bash
git clone https://github.com/anthropics/claude-agent-sdk-demos.git
cd claude-agent-sdk-demos
cd email-agent
```

You can substitute `excel-demo` or `hello-world` for `email-agent`. Then follow that demo's README for setup and usage. The demos are intended for local development only and should not be deployed to production or used at scale.